**Following a personal Claude account as it moves into an organization**

When a member's personal Claude account migrates into an organization, its conversations, projects, files and other data move with it, and the Claude Compliance API has an activity type for each stage. A migration that has begun moving data is logged as `account_migration_started`. One that ended with the data belonging to the organization is logged as `account_migration_completed`. One that stopped short of finishing is logged as `account_migration_failed`. All three can be requested together:

```
GET /v1/compliance/activities?activity_types[]=account_migration_started&activity_types[]=account_migration_completed&activity_types[]=account_migration_failed
```